**Q: Token script is written. Where does it go, and how does Claude Desktop on 3P find it?**

Install the script on every device, in a folder that only administrators can change. Then set the `inferenceCredentialHelper` key to the script's full path:

```json
{
  "inferenceCredentialHelper": "/opt/corp/bin/corp-cred-helper"
}
```

Claude Desktop on 3P calls this kind of script a credential helper: an executable on the user's machine that prints an inference token to stdout. The app runs the executable at the configured path and reads what it prints, so the file has to be present on each device that uses the configuration. If the same configuration covers Windows devices as well as macOS or Linux devices, put the Windows path in `inferenceCredentialHelperWindows`.